No failures and no lost reasoning in a test run do not prove that preserved thinking's prefix check was enforced. On the Claude API, that check verifies that the conversation before a thinking block is unchanged, and it may be recorded without being applied if the request names no mismatch behavior. What happens by default depends on the model (Claude Fable 5.2 and Sonnet 5.5+ are two with the check) and on the surface used. Stating a value under the header removes the ambiguity. The field to fill in is `prefix_mismatch_behavior`, with `"error"` or `"drop_block"`.